Version 2.17.0 of the Anthropic CLI (`ant`) alters how lists and streams look in YAML: from that version they are emitted as one YAML list. A CI job that reads session events with `--format yaml` would therefore see a different shape depending on which `ant` version is installed. For automation that reads lists or streams of Claude API data, the format to request is `jsonl`:

```sh
ant beta:sessions:events list --session-id session_01... --format jsonl
```